**Q: What makes something count as an "MCP Registry API"? Does it have to be the official one?**

No. "MCP Registry API" names any API that implements the OpenAPI spec defined by the MCP Registry, the Model Context Protocol service at `https://registry.modelcontextprotocol.io`. The spec is kept in the `modelcontextprotocol/registry` GitHub repository at `docs/reference/api/openapi.yaml`:

```
https://github.com/modelcontextprotocol/registry/blob/main/docs/reference/api/openapi.yaml
```

A third-party service that provides such an API is called an "MCP registry", in lowercase. The API served by the official service has its own name, the "Official MCP Registry API", and is a superset of the MCP Registry API. The MCP Registry is in preview, so breaking changes may occur before general availability.